**Who can open a "Share & copy link" link**

A link made with "Share & copy link" for a legacy Claude chat artifact on Team and Enterprise plans opens only for users in your organization who are signed in with their Team or Enterprise account. Outsiders can't open it, even when External sharing, the organization setting behind "Anyone with the link," is on. For an artifact made in a project, viewers also need access to that project.